# Anatomy of a Security posture request

The command below asks the Claude Compliance API Activity Feed for Security posture activities, the records of changes to attestations (statements that people record about security controls). A security information and event management (SIEM) integration sends this kind of request on a schedule.

```bash
curl --fail-with-body -sS -G \
  "https://api.anthropic.com/v1/compliance/activities" \
  -H "x-api-key: $ANTHROPIC_COMPLIANCE_ACCESS_KEY" \
  -H "anthropic-version: 2026-10-21" \
  --data-urlencode "activity_types[]=org_security_control_attestation_updated" \
  --data-urlencode "created_at.gte=2026-10-20T00:00:00Z" \
  --data-urlencode "order=asc" \
  --data-urlencode "limit=5000"
```

**Credential.** `x-api-key` holds a Compliance Access Key. The key has to cover the organization, and either the `read:compliance_activities` scope or the `read:org_audit` scope is enough.

**Version.** The second header is `anthropic-version: 2026-10-21`.

**Filter.** `activity_types[]` narrows the feed to Security posture activities.

**Range and order.** `created_at.gte` is the earliest `created_at` to return, `order=asc` puts the oldest activities first, and `limit` is 5000.

**Later pages.** When the response has `has_more` set to true, repeat the request with one addition: `after_id`, set to the `last_id` of the page just received. With ascending order, that returns the next page of newer activities. Everything else stays identical. In a scheduled run, calculate `created_at.gte` once at the start, in UTC and URL-encoded, and send the same filters and `order` on each page.

**No results.** A `data` array with no elements is a valid response. The feed contains only changes made since it started recording these activities for the organization, and it stays empty until an attestation is made or changed. To test it, confirm that the organization has these activities, ask someone to attest to a control, and send the request again after a while.